The instruction "link all my notebook entries," given to Claude by a user who has the Benchling connector set up, makes Claude query Benchling's database and retrieve the actual entry IDs with clickable links. These links maintain full traceability from Claude's summary back to the raw experimental data, which is essential for regulatory compliance and internal validation.